**An environment keeps the type it was created with**

A cloud environment cannot be turned into a self-hosted one by updating it through the Claude API, and the reverse conversion is refused too. The beta Update Environment method does accept either configuration shape, `BetaCloudConfigParams` or `BetaSelfHostedConfigParams` (or null), in its `config` parameter, but the type sent must match the stored one. A mismatch in `config.type` produces an HTTP 400 response, and the error code that reports it is `invalid_config_type_change`.